**Q: I set `OTEL_LOG_RAW_API_BODIES=1` expecting Claude Code's complete raw requests, but the JSON cuts off and earlier thinking is missing. Bug?**

Both are intended. That setting selects inline mode, where the `body` attribute of the `claude_code.api_request_body` OpenTelemetry event holds the JSON-serialized Messages API request parameters, such as the system prompt, messages and tools. Claude Code truncates it at the content limit, 60 KB by default, and redacts extended-thinking content in prior assistant turns.

To spot cut-off bodies, check `body_truncated`. It's `"true"` when inline truncation happened, and absent when nothing was truncated or when you use file mode. For untruncated bodies, switch to file mode with `OTEL_LOG_RAW_API_BODIES=file:<dir>`.